**Decision guide: which response fits an exposed MCP tunnel credential in Claude Enterprise**

An MCP tunnel encrypts requests from Anthropic to your proxy in a TLS session. The credentials involved are the connect token that authenticates the tunnel client, the setup token, the private keys of your certificate authority (CA) and server certificate, and the claude.ai account of an Owner (Owner or Primary Owner). Two procedures exist, a leak response and a compromise response. Choose by what could have been exposed.

| Possibly exposed | Procedure |
| --- | --- |
| One kind of token | Leak response |
| Both tokens | Compromise response |
| A private key | Compromise response |
| An Owner's account | Compromise response |

The dividing line follows what an attacker gains. With nothing but a connect token, an attacker cannot read your requests. They can divert requests to a tunnel client that they run, and those requests can fail.

Three sets of credentials go further and allow impersonation, meaning a proxy that Anthropic trusts and that reads your requests, OAuth tokens included:

- A connect token with a setup token lets the attacker add a CA of their own.
- A connect token with a private key is sufficient whether the key belongs to your CA or to your server certificate.
- An Owner's claude.ai session works by itself, since an Owner can create both tokens.

A compromised content delivery network (CDN) can reach two of these sets. It can steal both tokens in transit or take an Owner's session, and the TLS session does not prevent it from adding a CA and receiving your requests.